**Can Claude operate an app that doesn't expose an API?**

*Our inventory system is an old application with a GUI and nothing else. Is there any way to have Claude do work inside it?*

Yes. The Anthropic Python and TypeScript SDKs include a browser toolset and a computer toolset, both in beta. With them you can build an agent that works in a web browser or on a desktop, and that agent can use applications that have no programmatic interface.

Pick the toolset by where your application runs. If it's a web app, the browser toolset lets Claude navigate, read and interact with its pages. If it's a desktop program, the computer toolset gives Claude screenshots along with mouse and keyboard control. In both cases you supply a driver, the component that operates the browser or desktop.